A telecom reseller wants to check every prompt edit to its Claude-powered call summarizer against 500 transcripts, three repetitions each, with a second model scoring the results. The estimate from a small trial run came to triple what the team lead will approve.

That setup is an eval: inputs, a runner and a grader. The Claude API skill's eval-building workflow (`/claude-api build-eval`) names three levers for an eval whose projected cost is too high. The team can move the judge, the model that does the scoring, to a cheaper model. It can cache more aggressively. It can also trim the 500 transcripts to the discriminating cases, since a transcript that always passes or always fails says nothing about one prompt versus another.

Trimming changes the case count, so the developer presents a new estimate before running anything.